**`fast_supported`: where it helps and where it harms**

`fast_supported`, set to `true` in a model's entry, turns on fast mode for that model on a self-hosted Claude Managed Agents server where it is off by default. That covers `bedrock` and model gateways in any format other than `anthropic-messages`. Use it only when the provider serves that model in fast mode. The `vertex` provider has no fast mode at all. On `foundry`, keep `fast_supported` off the standard `claude-opus-5-5` model, because setting it there makes every turn fail for agents that request fast mode.